**How much of the upgrade preparation to run again**

Halfway through preparing a new version on Docker Compose, the developer of a library's book-recommendation agent gets an error and is about to paste the entire block of commands a second time.

In self-hosted Claude Managed Agents, the commands that prepare a new Compose release overwrite the new `.env` and `compose.config.yaml` on every run. Save any edits to those two files, then retry in the same terminal. The failing command decides what to repeat:

- **`tar`:** Fix the cause, then rerun all the commands.
- **`keep-names.sh` (the script that records database and volume names) or `cp`:** Follow the error, adding database or volume names to the old `.env` only if it asks. Then rerun just those two commands from the old Compose directory.

The narrower retry matters because extracting the archive again would erase any fix made to the new `docker-compose.yml`.